Nothing is partially applied when a workspace save in the Claude Console fails with either of two particular errors. One says Anthropic doesn't offer Human Review of data in your own storage; the other says Enterprise Frontier Safeguards (beta) needs the review off. To get past them with your Amazon S3 bucket, your organization must hold Anthropic's approval to switch the review off, and its policy must not demand it. The setting at stake in both errors is Anthropic Human Review.